**Choosing how much to delete in the Claude Code prompt**

Suppose the Claude Code prompt holds the text below, with the cursor at the end, and part of it is wrong.

```
explain src/utils/foo.ts
```

**Only the last piece is wrong.** Press `Option+Delete` on macOS or `Ctrl+Backspace` on Windows to delete just the previous word. These keys, like `Alt+B`, `Alt+F` and `Alt+D`, treat a word as a run of letters and digits. The characters `_`, `.` and `/` separate words, so the path consists of `src`, `utils`, `foo` and `ts`, and the previous word here is `ts`. The word shortcuts also work one word at a time in Chinese, Japanese and other text written without spaces.

**The whole path is wrong.** Press `Ctrl+W`. It deletes back to the previous whitespace and ignores punctuation, so all of `src/utils/foo.ts` goes in one press. An argument such as `--flag=value` would be removed the same way.

**Too much was deleted.** There are two ways back. `Ctrl+_` or `Ctrl+Shift+-` undoes the last input edit, returning the earlier text and the earlier cursor position. Alternatively, because `Ctrl+W` stores what it deletes, `Ctrl+Y` pastes the path again.

The word boundaries described here are the readline conventions that apply in Claude Code v2.1.261 and later.